There are two ways to carry on after the Claude Messages API pauses a server-tool turn with `pause_turn`, and the request's settings decide which one applies. An ordinary request appends the paused content as an assistant message and resends. A request with the beta feature Resumable Messages enabled continues with the resumption token of the paused response. Mixing the two is risky: a continuation that has Resumable Messages switched on and carries no token can fail with HTTP 400.